A ski resort's guest-services assistant costs too much per conversation, and the developer's first instinct is to route easy questions to a second, cheaper Claude model.

Anthropic advises a simpler experiment first: sweep effort, the parameter that controls how much thinking, tool calling, and self-verification the model does. He takes a sample of real guest conversations and runs it at two or three effort levels, recording quality and cost for each.

Every level needs its own session. Changing top-level effort partway through a session invalidates the prompt cache, which distorts the cost comparison.

The resulting curve of accuracy against cost is the baseline that any multimodel strategy must beat. His routing design is worth building only if it does better than what one model already achieves at some effort level.